An agent's status in the Claude Cookbook's async multi-agent orchestration recipe ends as "done" or "crashed". "Done" follows an `end_turn` stop reason, which returns the agent's text, or exhausting `max_turns`, which defaults to 20 and returns a notice. "Crashed" follows any exception, which is then re-raised, including the RuntimeError raised when `stop_reason` is neither `end_turn` nor `tool_use`.

```python
    hub.status[name] = "done"
    return f"[{name} hit max_turns={max_turns}]"
except Exception:
    hub.status[name] = "crashed"
    raise
```

A `tool_use` stop reason keeps the agent going. These rules belong to the recipe's Python function `run_agent`.